**Q: I figured the ticket hold limits in the Claude Commerce Agents entertainment demo are enforced by backend code. True?**

That is correct. In the entertainment example of Anthropic's anthropics/commerce-agents repository, the ticketing engine enforces hold limits, expiry and ownership in the backend. It follows the repository's pattern for multi-step flows such as holding seats and then confirming: the flow's state is kept by session, the backend raises its own exception class when a call comes out of order, and an executor subclass maps that class into a meaningful tool result. In this example, the executor subclass relays the ticketing engine's messages to the model.